The need to protect sensitive financial information was a crucial factor when one risk-automation company for banks and fintechs compared AI technologies. Its CTO said that Claude's approach to data privacy matched that need, and that Claude, with no model version specified, also stood out on performance, low latency, and the ability to scale costs by task complexity. Anthropic's case study sums up the decision as one based on speed, accuracy, and privacy measures. The company was Inscribe, and the CTO was Conor Burke.